A developer relations manager gathers user opinions from several places, and his product colleagues keep asking for one regular summary that they can count on. He is looking for a routine that another company has already run.

Sourcegraph, a code intelligence company that builds code search and navigation tools, set one up. According to Anthropic's Claude Enterprise case study, Sourcegraph incorporated Claude into a workflow for weekly community feedback reports. Claude processed data from various sources and generated comprehensive reports for the product team. The company needed this because it collects vast amounts of feedback from a diverse user base and had to process and act on it efficiently. The weekly report was one of two key workflows listed in the study; the other was a competitor sentiment dashboard.